**Why did Outtake start building AI agents for security, and what kinds of scams are they aimed at?**

Outtake built its fleet of cyber agents in response to AI making it cheaper and faster for bad actors to operate online. The agents fight back by identifying threat networks and dismantling them. Those networks span three kinds of fakes: fake executive profiles, cloned websites and fraudulent apps. One agent from Outtake, the Recon Agent, is built on Claude. It is the subject of an on-demand webinar on claude.com titled "Long Running Agents: How Outtake built a cyber investigator on Claude," where Outtake walks through it.